**A colleague swears Claude's responses always match the schema, so the tool runner needs no handling for mismatches. True?**

Not quite. A mismatch is rare, but it can happen. On models later than Claude 5.5, the response can carry the stop reason `schema_enforcement_failed`, which tells you the output didn't match your schema.

The tool runner, the beta helper in Claude's SDKs that automates the tool-calling loop, reacts to that stop reason by exiting the loop. There are two variations. If your code changes the messages during that turn, that exit doesn't apply. And if you use a JSON output format, the runner can raise a parse error instead. Your code should therefore be ready both for a final message with that stop reason and for a parse error.